**Q: `handle_zoom` in the Claude Cookbook: why does it need both an image and a `view_size`?**

Two different images are involved in the Python zoom tool, and the function needs something from each:

```python
def handle_zoom(
    original: PILImage.Image, view_size: tuple[int, int], x1: int, y1: int, x2: int, y2: int
) -> list[TextBlockParam | ImageBlockParam]:
```

`original` is the full-resolution Pillow image that the crop is cut from. `view_size` is the size of the copy Claude saw, meaning the output of `prepare_image()`, which resizes an image to the model's limits before upload. The coordinates `x1`, `y1`, `x2` and `y2` are pixels in that viewed copy, so `view_size` defines their coordinate space. A typical call passes `view.size` after `view = prepare_image(chart_image)`. The return value is a list of text and image blocks that serves as the tool result content.